# Design note: lenient input, defined output in hillclimb reporting

The hillclimb eval report tooling is flexible about the files it reads and specific about the files it writes. The dividing line is `state.json`: an adapter reads the run directory in whatever form it takes, and the renderer builds `report.html` from the state that results. Nothing else crosses between the two.

## Input side

The built-in `adapter.load()` absorbs differences between runs. A case id in `results.jsonl` is accepted as `case_id`, `id` or `prompt_id`. When `_state.json` has no `metrics` entry, the adapter derives the metric list from the union of all `grade` keys. These allowances are compatible with the v2 schema because the schema governs the adapter's product and places no demands on its input.

## Output side

The state has a defined shape in which `metrics`, `variants` and `examples` are required, whichever spelling or inference led to them.

The copy of the data embedded in `report.html` receives two treatments of its own. First, any tool payload larger than 24 KB is clipped and accompanied by a pointer to the trace file. Second, strings of 1 KB and up that repeat across transcripts move into `strtab`, a table that holds one copy of each. Occurrences become references of the form `"\u0001S:<key>"`, and `hc-adapt.js` swaps the text back in at load. Someone processing `state.json` directly will not find `strtab` there.